**Three lines for the runbook**

A solo developer is handing a dog-grooming booking service to a contractor and wants short notes on pushing agent changes safely. The Claude Managed Agents definitions are files in the repo, synced with `ant apply` from Anthropic's `ant` CLI (2.18.0 or later).

```sh
ant apply --dry-run -v agents/summarizer.md environments/cloud.yaml
ant apply agents/summarizer.md environments/cloud.yaml
ant apply
```

The first line prints the plan with every field and changes nothing. The second prints the plan and asks (y)es / (n)o / (d)etails, which requires a terminal. Without one, it prints the plan and exits, applying only with `--yes`. The third, used later with no arguments, reconciles every file already tracked in `claude-lock.json`, the file where `ant apply` records each resource's ID.